Yuki maintains a transcription service for a news desk. When a call ends, she wants her C++ program to release everything it set up, and she needs an order to follow.

The Meeting SDK Linux reference in the partner-built Zoom plugin (anthropics/knowledge-work-plugins) shows a cleanup function for the Zoom Meeting SDK:

```cpp
void CleanSDK() {
    if (videoHelper) videoHelper->unSubscribe();
    if (audioHelper) audioHelper->unSubscribe();
    
    if (m_pAuthService) {
        DestroyAuthService(m_pAuthService);
        m_pAuthService = NULL;
    }
    if (m_pSettingService) {
        DestroySettingService(m_pSettingService);
        m_pSettingService = NULL;
    }
    if (m_pMeetingService) {
        DestroyMeetingService(m_pMeetingService);
        m_pMeetingService = NULL;
    }
    
    CleanUPSDK();
}
```

It works in three stages. The video and audio helpers unsubscribe first. Next the auth, setting and meeting services are destroyed, each only if it exists, and each pointer is set to NULL. `CleanUPSDK()` comes last. Yuki's program can follow the same sequence at shutdown.